**Walkthrough: One Worker's Answer in AIKKA**

AIKKA is the smartphone voice survey tool of Pacific Community Ventures (PCV), a nonprofit community lender. As described in a Claude customer case study, it runs on Claude Opus through the API, and its surveys are part of PCV's national Good Jobs Community of Practice program among small business owners and their workers. Consider a worker who is upbeat about some parts of a job and unsure about others.

1. **Opting in and speaking.** The worker chooses to take part and answers an open-ended question aloud, in their native language, for up to five minutes at a time. The underlying technology supports a broad range of languages, but PCV's testing has confirmed accuracy specifically in English, Spanish, Hindi and Punjabi.
2. **Transcription.** An engine turns the recording into text.
3. **Tagging.** Claude labels the transcript for sentiment, emotion and theme. A mixed answer like this one is where providers differed when PCV ran identical transcripts through several of them. The case study says the others averaged such an answer to positive, while Claude held onto the contradictions. Chief Data Officer Sachi Shenoy illustrated Claude's output as “tepid positivity mixed with uncertainty,” and PCV went on to use Claude exclusively.
4. **Dashboard.** The tags feed a dashboard that updates as answers arrive.
5. **Feedback to the owner.** PCV uses Claude to synthesize worker responses and shares them with names stripped out. These feedback loops are meant to strengthen retention and job satisfaction, a practice that the case study calls often out of reach for small business owners.